Seconds after submitting a BigQuery job, a hospital supply planner polls for its status and is told the job does not exist. The job was accepted a moment ago, so the error looks wrong. The endpoint reference in the bigquery plugin's bigquery-api skill (anthropics/claude-tag-plugins) calls this location pinning.

BigQuery jobs run in the location of the data they touch. Once a job exists, every `jobs.get`, `getQueryResults` and `jobs.cancel` call must pass the same `?location=`. A missing or wrong location returns `404 notFound`, which the reference describes as misleading. If the planner's data and job are in `US`, the status poll becomes:

```
GET /projects/{p}/jobs/{jobId}?location=US
```

The same parameter goes on `GET /projects/{p}/queries/{jobId}` when fetching results and on `POST /projects/{p}/jobs/{jobId}/cancel` when cancelling.